An engineer on an insurer's voice bot began loading the caller's claim before the first model call, expecting a speedup. The silence before the first word grew instead.

The Claude Cookbook on latency optimization (November 2, 2026) saw the same pattern in its phone line eval on the Claude API. Time to first token (TTFT) came down to whether the first call thinks. Prefetching the claim made it think, and so did choosing Haiku 5.5; both pushed TTFT back. On Opus 5.5 at low effort with fast mode, p90 TTFT went from 0.65 seconds to 0.92 with prefetch. On Haiku 5.5 at medium effort it went from 0.82 to 2.60 seconds.

Model size and effort barely mattered, and returning bigger pages of results did not seem to affect TTFT much. On a similar workload, the engineer should try removing the prefetch and measure again.